**Claude Code's own git commands in 2.1.309**

The git commands that Claude Code runs for itself were improved in version 2.1.309 in two ways. On Windows, many of them became faster. On every platform, errors from those commands now show in English, even when git is set to another language.